**Adding project rules to Claude's in-session security checks**

A team that wants Claude Code to check for its own security rules has two places to put them. Plain-language instructions for the model reviews that follow turns and commits go in a Markdown file, and string or regex rules for each file edit go in a YAML or JSON file. Neither file can switch off a built-in check, since both only add. These are the guidance file (`.claude/claude-security-guidance.md`) and the patterns file (`.claude/security-patterns.yaml`) of the security-guidance plugin.